**Q: Our prices change by date and by account, and we search on fields retail doesn't have. I figure that means extending the product and filter schema in the `/scaffold-commerce-agent` backend. Correct?**

A: No, the schema stays as it is. In a backend scaffolded by the commerce-builder plugin's `/scaffold-commerce-agent` command (anthropics/commerce-agents), domain-specific search dimensions go in `SearchFilters.attributes`, and you describe them in `domain_search_notes`. A price that depends on the request, a date, or an account states that context in `Product.attributes`, and for a request-dependent price the dimension also goes in `domain_search_notes`.

A related rule applies when several sellers offer one item: the backend returns the offer it would sell.